**My ticket routing prototype is moving off my workstation to run as a backend service. I've been using CLI sign-in for the Claude API. What's the option for the deployed version?**

Workload Identity Federation is the credential option to look at for a service. CLI sign-in, which you already use, is an option meant for a developer's own machine. A ticket router built on Claude needs a Claude API credential wherever it runs, and that credential can follow the environment: CLI sign-in while you develop locally, Workload Identity Federation once the code runs as a service. Both are examples of suitable credentials for this kind of project.